`OPS_ANT_PROFILE=1` mounts the user's `ant auth login` profile, read-only, into the ops container of Anthropic's openshell-policy quickstart, the container that runs tools beside the Dockerized NVIDIA OpenShell gateway. Commands that call the API with the user's own credentials need it, such as `make reviewer` and `make demo`.

```sh
OPS_ANT_PROFILE=1 scripts/ops make reviewer
OPS_ANT_PROFILE=1 scripts/ops make demo
```

The variable must never be set for the dispatcher, the service started by `make dispatcher` that polls for work, because the dispatcher runs on the environment key alone.